Productivity lift, cost per commit, and annual value are the three figures that an Enterprise admin can consult when asking what Claude Code is worth to the organization. All three are estimated values. They appear on the value tab, one of two Claude Code tabs that Anthropic added to Claude Enterprise analytics; the other one is the usage tab.